**Q: How are the week-over-week movers on the morning-plant-pulse dashboard calculated, and what if some days are incomplete?**

In the Claude for Manufacturing plugin, the morning-plant-pulse Trend panel compares the seven production days ending on the report day with the seven days before them, using only `data_complete` records. It does this for four measures: output against plan, OEE by component, downtime minutes and scrap dollars.

Each mover names the metric, last week's value, this week's value and the change. It also says how many of the seven days each side rests on, for example *"5 of 7 days"*, so a week with missing days is visible. If the earlier window has no complete record at all, the section is skipped and the page says why.